Servers in a self-hosted Claude Managed Agents deployment can't start without privileges on the tables that a new release adds. That becomes a concern if one database role runs migrations and another role runs the servers. Each time you upgrade, give the servers' role as the grant target: on Docker Compose, use `store.migrate_grant_to` in `compose.config.yaml`, and on Kubernetes, use `migrate.grantTo` in the server values file.